**The member's part in tunnel verification**

Verification of a Claude Enterprise MCP tunnel is a live test carried out with a member of your organization. It has three actions, all done by that member. They open their connector settings in claude.ai and locate the connector for the tunneled MCP server. They click **Connect**, which signs them in. Finally, they ask Claude to use one of the tools that the connector offers. The engineer then reads the `mcp-proxy` log to see how the MCP server responded.